# From Research to Roadmap: One Sequence Through the Product Management Plugin

The slash commands in Anthropic's Product Management plugin can be read as stages in taking a feature from evidence to plan. This is one possible order.

**Stage 1: Synthesize what users said.** `/synthesize-research` converts interview notes, survey data, and support tickets into structured insights. It finds themes, builds personas, and surfaces opportunity areas backed by evidence. The plugin's example workflow offers three ways to supply research: pasting it, uploading files, or pulling it from connected sources. The user in that example pastes 8 interview transcripts.

**Stage 2: Test the proposed solution.** The README's illustrative `/brainstorm` session begins with a suggestion to add AI-powered search. Before accepting that solution, the reply asks what problem users have. Several distinct approaches are then generated, assumptions are challenged, and the cheapest experiment is suggested for the riskiest assumption.

**Stage 3: Write the spec.** From a feature idea or problem statement, `/write-spec` writes a feature spec or product requirements document (PRD) with user stories, prioritized requirements, success metrics, and scope management. PRD structure, user stories, requirements categorization, and acceptance criteria are the subjects of the `feature-spec` skill.

**Stage 4: Place the work on the roadmap.** `/roadmap-update` creates, updates, or reprioritizes a roadmap. It supports Now/Next/Later, quarterly themes, and OKR-aligned formats, with dependency mapping. The `roadmap-management` skill covers roadmap formats, dependency mapping, and the prioritization frameworks RICE and MoSCoW.